Some work belongs to one person: it uses that person's account and tools, and no one else needs to see it. Claude Tag handles this kind of work in a direct message (DM) with Claude. The deciding difference is whose name the work carries. Claude operates under its own name when it works in a channel, but in a DM it serves as an extension of the person it is talking to.